**Unchanged drop count after a correct preserved-thinking fix**

A developer removes one of several history edits on a request, replays the conversations on the Claude API with Claude Fable 5.1, and sees the same breaks as before. This result is expected. Any edit left between the two requests where the conversation first breaks still invalidates the `thinking` blocks, so the number dropped stays fixed until all of those edits are cleared. Keep the fix and check whether its line vanished from the `prefix_diff.py` output. The end-to-end count, which comes from the replay probe, becomes informative once that output has no edits left.